`inMainClient` is the Zoom Apps SDK running context in which a Zoom App runs in the main Zoom window, not during a meeting. It is used for dashboards, settings and pre-meeting setup. The partner-built Zoom plugin in Anthropic's knowledge-work-plugins repository gives its key limitation as no meeting context, no participants and no sharing, so `getMeetingContext()` will fail. `getUserContext()` works, and `connect()` can still be used to sync with a meeting instance later.

```javascript
if (configResponse.runningContext === 'inMainClient') {
  // NO meeting APIs available - getMeetingContext() will fail
  const user = await zoomSdk.getUserContext();
  console.log('Name:', user.screenName);
}
```